Two cases in Claude Models on Google Cloud (Anthropic managed) involve no Google prompt to allow the Claude Console. The first is a request from your own code, whether it calls the API directly or goes through an SDK. The second is a person who signs in with Workforce Identity Federation. The prompt in question is Google's consent screen, which might appear for other people when they open the Claude Console.